Swapping an agent's MCP server or tool configuration on a session that had already started became possible in Claude Managed Agents on May 19, 2026. A second need was met on the same date: reaching MCP servers that are located in a private network. The feature for that private-network connection, available then as a research preview, is MCP tunnels.